"Which stores sold the most garden furniture last quarter?" A merchandising analyst knows exactly what she wants to ask, but she doesn't remember the table names and rarely writes queries. Her retailer keeps its data in Oracle AI Data Platform (AIDP) Workbench.

Oracle's plugin for Claude Code, the Oracle AI Data Platform Workbench Engineer Agent, addresses both gaps. According to its marketplace listing, the plugin discovers the user's catalog into a grounding cache and turns plain English into accurate Spark SQL, the query language it produces for the Spark/Delta lakehouse. The accuracy claim is the listing's own.

In practice there are two parts. The plugin discovers her catalog and holds what it finds in the grounding cache, and she states her question in plain English for the plugin to turn into Spark SQL.